Connected apps in Claude are outside services, such as Spotify or Instacart, that a person has linked to Claude. Once an app is connected, Claude can raise it in a conversation without being told to. The trigger is fit: if the app suits what the person is doing at that moment, Claude may bring it up on its own. A person who has connected Instacart, for instance, is not required to type "Instacart" in each request where the app would be relevant.